**How many levels of access does the Security posture page have?**

*Writing an onboarding sheet for our claude.ai admins. I need the permission levels for the Security posture page, lowest to highest, with what each one allows.*

There are three. At the bottom, **Can view** lets a member see the page and nothing more: no attesting, no clearing. In the middle, **Can manage** adds the ability to attest and to clear an attestation. At the top are **Owner**, **Primary owner**, and any custom role with **Owner access**, which can see, attest, and clear, and are the only ones able to turn the page off and on.

For your sheet, note that **Can view** and **Can manage** are settings in the **Security posture** row on a custom role's **Admin permissions** tab, while **Owner access** is a separate row there.